A learner who wants to study the advanced side of the Model Context Protocol (MCP) can follow an 11-lesson sequence on Claude Academy. The material moves through three groups in order: one on core features, one on transports and communication, and one for assessment. Their exact titles are "Core MCP features", "Transports and communication" and "Assessment and next steps". The course that holds them is named "Model Context Protocol: Advanced Topics".